**My scheduled Claude Code GitHub Action job writes a report, and I'd love to read it right on the run page. Is there a switch for that?**

There is. Put `display_report: "true"` under `with:` in the action step, and the report appears in the run's summary.

```yaml
- uses: anthropics/claude-code-action@v1
  with:
    anthropic_api_key: ${{ secrets.ANTHROPIC_API_KEY }}
    prompt: "Generate a summary of yesterday's commits and open issues in ${{ github.repository }}"
    display_report: "true"
```

Weigh two cautions before enabling it. Turn it on only if you trust everyone who writes the commits and issues that Claude reads. Also remember that the report is readable by anyone who can view the run.